`BetaMessage`, `BetaStopReason`, `BetaContextManagementConfig`, `BetaMcpToolset`, `BetaRequestMcpServerUrlDefinition` and the `BetaTool*` classes are beta-endpoint types in the Claude API Java SDK. Their package is `com.anthropic.models.beta.messages`, used by `client.beta().messages()`. The same package also defines its own `MessageCreateParams`, which carries no `Beta` prefix and shares its name with a class in the non-beta package.

```java
import com.anthropic.models.beta.messages.BetaMessage;
import com.anthropic.models.beta.messages.BetaStopReason;
import com.anthropic.models.beta.messages.MessageCreateParams;
```